**Q: I noticed the S&P Global earnings preview template has a separate script tag for every chart. I'm guessing that's so one broken chart doesn't take down the rest?**

That is the stated reason. The report template for the earnings-preview-beta skill, in the S&P Global plugin of the anthropics/financial-services repository, says "A syntax error in one chart must NOT break the others." Each chart's data call therefore gets its own `<script>` tag, wrapped in try/catch, with a `console.error` message naming the figure. Figure 3, with the template's sample data, looks like this:

```html
<script>
try {
  createRevGrowthChart('chart-rev-growth',
    ['Q1 FY25','Q2 FY25','Q3 FY25','Q4 FY25'],
    [6.0, 4.8, 3.1, 2.7]
  );
} catch(e) { console.error('Figure 3 error:', e); }
</script>
```